**Code review: null, empty and absent are not the same in Compliance API settings**

This Python helper summarizes a parsed response from the Compliance API's `GET /v1/compliance/organizations/{organization_id}/settings`:

```python
def status(response, name):
    values = {s["name"]: s["value"] for s in response["settings"]}
    return "on" if values.get(name) else "off"
```

The truthiness test folds a missing entry, null and an empty value into "off", but those states mean different things per setting.

- `cowork_otlp_content_capture` lists the kinds of content that Cowork's OpenTelemetry export may include. An empty list means none. Null means the organization has not saved a list, so each device's own configuration decides, or Cowork's default where a device has none. Reporting null as "off" is wrong.
- `data_retention_periods` is a map keyed by data type. A missing key means no organization-level administrator-configured period is in force for that type, though Anthropic's service defaults may still apply. A key of `all` covers every type and is then the only key.
- `claude_data_certified_queries_plugin_id` can produce a false "on". The ID of the plugin that stores Claude Data certified queries is returned even when certified queries are turned off or the plugin was deleted. Null means no plugin is chosen or its ID was not recorded.
- `claude_code_default_worker_pool_id` is the ID of the default pool of self-hosted runners for Claude Code cloud sessions. Null should read "not configured".

Two cases come out right when empty or absent. `ip_allowlist_ip_ranges` is empty while the IP allowlist is off. `inference_hooks_configuration` is absent unless `inference_hooks_enabled` is true and an endpoint is saved, and absence means no prompt is inspected.

The requested change keeps the states separate and leaves interpretation to per-setting code:

```python
def state(response, name):
    values = {s["name"]: s["value"] for s in response["settings"]}
    if name not in values:
        return "absent"
    if values[name] is None:
        return "null"
    if values[name] in ([], {}):
        return "empty"
    return "set"
```